Show notes for a podcast network are drafted by an agent that occasionally returns with no advice, even though it clearly asked a stronger model for some. The developer has been discarding these responses as failures.

They are paused turns. The agent uses the advisor tool, a beta Messages API feature (header `advisor-tool-2026-03-01`) through which a faster executor model consults an advisor model. A response with `stop_reason: "pause_turn"` and a `server_tool_use` block named `advisor` without a result holds a dangling advisor call, and the advisor runs when the turn is resumed.

This state arises only if no client `tool_use` block in that turn is awaiting the application's result. Had the executor also called one of the developer's own tools, the stop reason would be `"tool_use"`, and the advisor would run on the next request, after the `tool_result` blocks are sent.